**We jumped from Anthropic Java SDK 2.2.0 to 2.3.0 and a reference to an old model no longer resolves. Bug?**

It is probably an intended change. Version 2.3.0 of the Anthropic Java SDK, released on 2025-08-05, removed older deprecated models, so code that referred to one of them needs to be pointed at a model that the SDK still lists. The same release added `claude-opus-4-1-20250805`, the Claude Opus 4.1 model. Before you pick that one as the replacement, be aware that a later release, 2.37.0 (2026-06-05), marked Claude Opus 4.1 as deprecated.